Management review, final adjustments, the hard close and period lock, the reporting package and forecast updates come last in a month-end close, at Level 5. They wait on Level 4: draft financial statements, preliminary flux (variance) analysis, consolidation and eliminations, the equity roll-forward, and the tax provision, which requires finalized pre-tax income. Level 4 in turn waits on Level 3, where the preliminary trial balance and adjusting entries sit beside balance sheet reconciliations (all journal entries posted first) and intercompany reconciliation (both sides posted first). This ordering comes from the dependency map in Anthropic's `close-management` skill, in the knowledge-work-plugins finance plugin.